The agent session suggesting prompt changes for a veterinary appointment bot on the Claude API is also asked to produce a summary web page of the results. Writing it by hand would mean reading through the saved conversations.

That conflicts with how an eval hillclimb (repeated rounds of change and scoring) works on Claude Platform. The session that proposes changes must not see held-out content, meaning material from the test cases reserved for measurement, and it reads no transcripts itself. Any results page beyond `report.html` is therefore built by a script. Using a script is not a shield, though: whatever it embeds gets read once the session opens the page to check it. The script must link to test-split transcripts, artifacts and judge explanations and never copy their contents in.